**`AsIChatClient()` and sampling options in C# SDK v13**

`AsIChatClient()` returns an `IChatClient` adapter for calling the Claude API from C#. In SDK v13, the `Anthropic` package version 13.0.0 that first uses API version `2026-10-21`, these adapters ignore three sampling options: `ChatOptions.Temperature`, `ChatOptions.TopK`, and `ChatOptions.TopP`. Values assigned to those properties have no effect on calls made through the adapter, so code upgraded from v12 should not count on them.